**Q: So here's what I'm trying to figure out. Our team likes Artifacts in Claude Enterprise, and they show up in a few places: regular chats, Cowork, Claude Code, and pages people publish. Does the BAA treat all of those the same?**

It doesn't. Under Anthropic's Business Associate Agreement (BAA), Artifacts in Claude Enterprise are eligible only in chat. Published artifact pages are not covered, and neither are artifacts in Cowork (local mode) or Claude Code (local mode), even if they are accessible in your organization. Of the four places you named, only regular chats qualify. That coverage requires the Primary Owner to have activated HIPAA compliance in organization settings under "Data and privacy" and accepted the BAA.